**Where the specification of a promoted MCP extension ends up**

A developer looking for the text of a Model Context Protocol (MCP) extension that has joined the core specification will no longer find it under `specification/beta/` or `specification/stable/` after the promoting protocol revision ships. That text still matters, because the extension's final revision applies to earlier protocol revisions. Upon release of the revision that makes the feature core (revision R), the specification is relocated to `specification/archived/`.